Reviewers in a traditional workflow first see a change as a finished diff, and by that time rework is slow. The approach behind the diff was never reviewable, since it lived in one engineer's head or, at best, a comment on a ticket. Claude Academy's AI-native SDLC playbook addresses this by putting a written plan first, so that the engineer fixes the approach before any code exists. Claude writes that plan in Claude Code plan mode.